Suppose Claude Code is working in a developer's terminal, IDE, or Desktop app with **Local** selected, and the developer wants to steer it from a phone or a browser. That session runs on the developer's machine, not in the cloud, so a cloud session isn't the tool for reaching it. The feature that connects another device to a session running locally is Remote Control.